**Q: Admin here. With `managedSourcesBehavior: "merge"`, I expect Claude Code to combine values across our managed sources. Does that hold for the sandbox AWS credential pairs and ripgrep config?**

Not for those two keys. Claude Code 2.1.257, dated September 1, 2026, changed `managedSourcesBehavior: "merge"` so that `sandbox.credentials.awsPairs` and `sandbox.ripgrep` are no longer built by combining what each managed source provides. Each is taken whole from the highest managed source that sets it.

In practice, if two managed sources both define `sandbox.credentials.awsPairs`, the higher one's value is used in full and the lower one contributes nothing to that key. The same goes for `sandbox.ripgrep`. Put the complete value you want in the highest source that sets the key.